A student building his first video chat project sees a line in his output reporting code 0 right after he tries to join a session. He assumes something has gone wrong and spends an evening hunting for the fault.

There may be no fault. The Zoom plugin for Claude, a partner-built plugin in the anthropics/knowledge-work-plugins repository, adds a note to the join-failure part of its Zoom Video SDK troubleshooting reference: "Error code 0 often means success - check the SDK enum values." An enum is the SDK's list of named values that the numeric codes stand for. The note says "often", which leaves room for exceptions, so the student should not treat 0 as either a failure or a guaranteed success. He looks up what 0 maps to in the SDK's enum values and decides from that.